**Thinking: the cases that call for a change**

Thinking, the Claude Platform feature in which Claude reasons before answering, is worth adjusting in four situations:

- You want to see how Claude reached an answer.
- Hard questions are getting shallow answers.
- You pay for more reasoning than routine requests need.
- You run long agent tasks, and users can't tell what's happening.

Outside these cases, the default suits an app that shows only answers whose quality and cost meet its needs.